**Q: Our Claude Code self-hosted runner has a lifecycle hook that uses git with a local-path remote. It worked until we upgraded. What changed?**

Claude Code 2.1.280, dated September 22, 2026, changed how git behaves inside lifecycle hooks on the self-hosted runner. From that release, local-path remotes and `git://` remotes in those hooks needed `GIT_ALLOW_PROTOCOL`, which is the first thing to check in your case. A second change may affect you as well: git in lifecycle hooks began ignoring hook folders and programs named in the runner's shared git files. If your lifecycle hook depended on either of those being picked up, it needs adjusting too.